**`"external-idp"` on the Bedrock provider: required keys**

`inferenceCredentialKind: "external-idp"`, which Claude Desktop v2.7032.0 (2026-09-22) added for third-party (3P) deployments, signs users in through the organization's OpenID Connect identity provider. On the Bedrock provider it has two extra requirements. The user's token goes to a proxy that validates it, so `inferenceBedrockBaseUrl` is required. Model discovery is also absent in this mode on Bedrock, so the models must be listed in `inferenceModels`.